**New admin here. How do I trigger an Auto mode check in Claude Desktop to see whether it gets through our LLM gateway?**

On a device where **Server-side Auto mode checks** is on, write down the time in UTC. Start a new Code session on the device itself, not on an SSH host, pick a model that supports Auto mode, and set the permission mode to **Auto**. Then request something that Auto mode reviews, such as creating a file outside the project folder or fetching a web page. If a card with **Continue** shows up, select **Continue**, because the session may not write its result until you answer. Even when the action or the turn fails, export the diagnostic report right away from **Help > Troubleshooting > Generate Diagnostic Report** with **Export to file**.